**Am I right that Michigan's Medicaid manual is one giant file, with no way to link to a single chapter?**

That matches what the state Medicaid policy checklist in the fraud-detection skill of Anthropic's anthropics/healthcare repository records. The MDHHS Medicaid Provider Manual is a single monolithic PDF of about 23 MB, issued quarterly. Its chapters exist only as internal bookmarks inside that file, so there are no per-chapter URLs to fetch one at a time. Michigan's row accordingly shows 1 in the checklist's "PDFs" column. Downloading is not the obstacle here, since the checklist notes that the command-line tool curl works for the manual.